Some verses from a custom greeting card shop reach the preview screen with `<thinking>` markup in them. The shop runs Claude Opus 5 with thinking off, and its developer has responded with a cleanup regex plus a prompt line forbidding the model to reason.

Claude Opus 5 with thinking off can put `<thinking>` and other internal XML tags, or even tool calls, into its text. The recommended remedy on the Claude API is to use adaptive thinking, `{"type": "adaptive"}`, and choose a lower level for `output_config.effort`.

When thinking must stay off, the prompt line is the thing to delete. Instructions that tell the model not to think make the tags more likely, so the developer's addition works against its purpose. The same warning holds for Claude Sonnet 5.5 when it runs with `"between_tools"`, its setting for thinking off.